On his second day at a sailing-charter booking company, a junior engineer is asked to run the itinerary generator locally. The config wants an ID starting with `wrkspc_`, and the page where it is listed won't open for him.

That ID names a workspace in Claude Models on Google Cloud (Anthropic managed), and it is shown in the Claude Console at **Settings > Workspaces**. Google Cloud IAM controls who can open that console. Of the three predefined roles, only `roles/claude.admin` allows it, so an engineer holding just `roles/claude.user` can send messages but can't view the page.

The fix is to ask someone who can open the Claude Console to send the ID. Once a colleague passes it along, he sets it for the beta SDK client and the `ant` CLI:

```bash
export ANTHROPIC_GOOGLE_CLOUD_WORKSPACE_ID="wrkspc_01AbCdEf23GhIj"
```